Errors from `include_inherited`, the Claude Tag API query parameter that asks for settings after inheritance, come in two kinds. A `400` follows when its value isn't a boolean or when it accompanies a setup or update request; those writes always answer with stored values. A `503` occurs when the parameter is `true` and the API can't read one of the levels that settings are inherited from, and the fix is to send the same request again. The API is a beta offered only to Claude Enterprise organizations.